An IT administrator at a logistics firm wants Claude to get short-lived access to an internal shipping API from Slack channels. His company's login server issues tokens at `https://auth.example.com:8443/oauth2/token?tenant=main`, and he plans to paste that address into the setup form.

The feature he needs is an authorization server connection in Claude Tag's federated agent access, but that address breaks its rules. The **Token endpoint** must be a full HTTPS URL of at most 256 characters (current behavior, may change). A path is optional. A port, query, fragment, user name, password, spaces, and special characters are not allowed. The host must follow the same rules as a gateway address, and a trailing slash is dropped.

He has to serve the endpoint at an address without the port and query, such as `https://auth.example.com/oauth2/token`, and enter that address.